Multiagent orchestration in the Claude Managed Agents beta, which coordinates several agents in one session, supports models from five families.

- Opus: `claude-opus-5-6`, `claude-opus-5-5`, `claude-opus-5`, `claude-opus-4-8`, `claude-opus-4-7`, `claude-opus-4-6`, `claude-opus-4-5-20251101`
- Sonnet: `claude-sonnet-5-6`, `claude-sonnet-5-5`, `claude-sonnet-5`, `claude-sonnet-4-6`
- Haiku: `claude-haiku-5-5`, `claude-haiku-4-5-20251001`
- Fable: `claude-fable-5-2`, `claude-fable-5-1`, `claude-fable-5`
- Mythos: `claude-mythos-5-2`, `claude-mythos-5-1`, `claude-mythos-5`, `claude-mythos-preview`

Two of these IDs end in a date: `claude-opus-4-5-20251101` and `claude-haiku-4-5-20251001`.